# Code review: a Python formatter for spend limit activities

This Python function was submitted to summarize spend limit events read from Claude's Compliance API feed (`GET /v1/compliance/activities`):

```python
def describe(a):
    if a["type"] == "platform_spend_limit_created":
        return f"{a['spend_limit_id']}: created at ${a['limit_usd']}"
    if a["type"] == "platform_spend_limit_updated":
        return f"{a['spend_limit_id']}: now ${a['limit_usd']}"
```

**The unit is wrong.** Despite its name, `limit_usd` counts USD cents, on the creation event and on the update event alike. It needs dividing by 100 before a dollar sign goes in front.

**The identifier is wrong for creations.** `spend_limit_id`, the limit's UUID, is an optional field of the updated and deleted activities only. The identifier shared by created, updated and deleted events is the optional `tagged_spend_limit_id`, which looks like `"spl_01..."` and matches what the Admin API returns.

**Not every update changes the amount.** `platform_spend_limit_updated` is also logged when a limit is snoozed or its snooze is removed. On those events `limit_usd`, `previous_limit_usd` and `limit_action` are not set, since they are filled only for amount changes. The boolean `ignore` works the other way round: it says whether the limit is being snoozed and is unset when the amount changed.

Suggested revision:

```python
def usd(cents):
    return "unknown" if cents is None else f"${cents / 100:,.2f}"

def describe(a):
    ref = a.get("tagged_spend_limit_id")
    if a.get("type") == "platform_spend_limit_created":
        return f"{ref}: created at {usd(a.get('limit_usd'))}"
    if a.get("type") == "platform_spend_limit_updated":
        if a.get("limit_usd") is not None:
            return (f"{ref}: {usd(a.get('previous_limit_usd'))} -> "
                    f"{usd(a['limit_usd'])}, {a.get('limit_action')}")
        return f"{ref}: snoozed={a.get('ignore')}"
```

The revision prints `limit_action`, which is either `notify_only` or `notify_and_pause`, so readers also see what happens when the limit is reached.